The spelling of the model ID has been checked twice, and the Claude API still rejects the request as not found. Three explanations remain. The model may have been retired, so its ID no longer works. It may be a real model that this organization does not have available. Or the model may be fine and the URL wrong, pointing at an invalid endpoint. Each of these is reported as 404 Not Found, type `not_found_error`.